Sending `system` or `tools` on a continue request, even as `null`, returns a 400 in a message thread (beta) on the Claude Messages API. A continue request is a turn that adds new messages to a conversation the server already holds. Application code can avoid tracking that rule: declare the conversation-wide settings once, pass one new message per turn, and let the SDK leave both fields out. The SDK thread helper works this way, shown here in TypeScript (`@anthropic-ai/sdk` 1.2.0 or later):

```typescript
const thread = client.beta.messages.thread({
  model: "claude-opus-5-6",
  max_tokens: 16000,
  cache_control: { type: "ephemeral" },
  system: "You are a cooking tutor.",
});
await thread.send({ role: "user", content: "How do I poach an egg?" });
```